The `platform_workspace_archived` activity type in the Claude Compliance API records that a workspace was archived. It is one of the objects that `GET /v1/compliance/activities` can return in `data`. Its `workspace_id` string holds the tagged ID of the workspace that was archived, and the object also includes an `actor` field.

```json
{
  "type": "platform_workspace_archived",
  "workspace_id": "wrkspc_01HX..."
}
```